The extended thinking parameter `budget_tokens` has different spellings across the Claude SDKs. In the Java and PHP SDKs it is `budgetTokens`, starting with a lowercase letter. In the C# and Go SDKs it is `BudgetTokens`, starting with a capital. All of these names refer to one parameter, and Claude 4.7 and later models return a 400 error when a request sets it.